An engineer at a wireless hardware startup has an idea for a new antenna design. Before he meets the company's lawyer, he wants to look around widely: earlier patents, technical papers, court decisions, industry standards and ordinary websites. Checking each kind of material in a different place would take up his week.

The Solve Intelligence plugin for Claude covers that spread. According to its Claude marketplace listing, the plugin lets users search across four groups of material: patent and non-patent literature, legal texts and case law, SEP technical standards, and the open web. Non-patent literature means published writing other than patents. Because the plugin connects Claude to Solve Intelligence, the engineer can run these searches from within Claude. He adds it with the "Add to Claude" link on the Solve Intelligence listing, then asks for searches across the kinds of material he needs.